A missing key in an Access Transparency event is not always an error. Take an `anthropic_access` activity from the Compliance API Activity Feed. If the content was not created under a user profile, it has no `uprof_...` value, so `user_profile_id` is absent. If the event has no leaf in the organization's transparency log (beta), `transparency_log_leaf_index` is absent. If the access by Anthropic personnel was not scoped to a workspace, `workspace_uuid` is absent.